**Does each topic get only one lesson?**

*A colleague told me the core topics in Claude Academy's "AI Capabilities and Limitations" course are one lesson apiece. I'm planning my study time, so is that right?*

That count is too low: every core topic has two lessons. The first carries the topic's own name, and the second is a "Try It Out" lesson on the same subject. The pairs run as follows:

- "Next Token Prediction", then "Try It Out: Next Token Prediction"
- "Knowledge", then "Try It Out: Knowledge"
- "Working Memory", then "Try It Out: Working Memory"
- "Steerability", then "Try It Out: Steerability"

Across the four topics, that makes eight lessons, not counting those in the course's opening and closing sections.